**Code intelligence for .kt and .kts files in Claude Code**

Files ending in `.kt` (Kotlin source) and files ending in `.kts` (Kotlin scripts) can both receive code intelligence in Claude Code through one marketplace plugin. Its listing claims that the intelligence is "IDE-quality." The plugin that makes this claim, powered by JetBrains' official Kotlin Language Server, is called Kotlin LSP.